For a dashboard that compares answers by model, attribution has to be right, and a streamed Claude API reply may have been started by one model and continued by another. That happens under the server-side fallback beta, where the API retries a refusal on a second model, possibly after some text has been delivered. Labeling or logging code therefore needs to mark the takeover point, and the stream supplies it as a `fallback` block.